A creation timestamp does not tell you when a plugin first became visible in a Claude Enterprise organization's plugin list. A plugin can appear carrying a `created_at` from before your previous check, which means a query for "everything created after my last run" may silently skip it. For that reason, a weekly report of new plugins should not depend on `created_at[gt]`. It should request the whole list from the Plugins API with `GET /v1/organizations/plugins` and diff the returned `id` values against those recorded the week before.